Requesting a review, approving it and cancelling it are actions that attach to one specific version of a file, and a user can carry them out while staying in the current workflow. The tools behind these actions are `create_review_request`, `approve_review` and `cancel_review`, with `get_reviews` completing the set of review tools. All four belong to Rockhopper MCP, which is listed in the Claude marketplace and connects governed files to an AI assistant.